**`ExitPlanMode` deny rules, `permissions.denyInsteadOfPrompting` and resumed sessions**

Two pieces of Claude Code configuration can stop plan mode from being restored: a deny rule that removes the `ExitPlanMode` tool, and the `permissions.denyInsteadOfPrompting` setting when it is on. Both matter when you resume a session that ended in plan mode from the command line or with `/resume`. On a terminal resume, either one makes the session start in the permission mode a new session would start in.